**I built my Zoom chatbot and checked the Team Chat box, but the bot is nowhere to be found in Team Chat. What might I have missed?**

Check whether Team Chat Subscription is enabled. The Team Chat setup guide in the Zoom plugin, part of Anthropic's `knowledge-work-plugins` repository, warns that a bot will not appear in Team Chat unless that subscription is turned on. Two webhook settings configure it. The Slash Command is the command that invokes the bot, for example `/mybot`. The Bot Endpoint URL is your webhook endpoint, for example `https://yourdomain.com/webhook`. Selecting Team Chat on the Surface tab is one step in the guide, and enabling the subscription is a separate one.